**Proxy, gateway, or library: part of the prefix check picture**

A proxy, gateway, or library that carries an application's requests to Claude has a bearing on the prefix check. That check runs when thinking blocks are sent back to a model with preserved thinking, and it fails if `system`, `tools`, or an earlier message changed after a block was produced. A developer whose traffic passes through such a layer should compare what the layer sends onward with what the application itself sent.